**Cached grammars lack the safeguards of message content**

The two halves of a schema-constrained Claude request are protected differently. Message content, meaning prompts and responses, falls under HIPAA safeguards and is the only place for protected health information (PHI). The JSON schema becomes a compiled grammar held in a separate cache that doesn't receive those protections. For that reason, `pattern` regular expressions, `const` and `enum` values, and property names must all be free of PHI. This warning accompanies the HIPAA eligibility of structured outputs.